**Q: I want Claude Code telemetry to include what users type, but not the assistant's replies. Is turning on prompt logging all I need?**

Turning on prompt logging alone gives you both. Claude Code doesn't log user prompt content by default, and `OTEL_LOG_USER_PROMPTS=1` enables it. A second variable, `OTEL_LOG_ASSISTANT_RESPONSES`, controls the assistant's response text on `assistant_response` events: `1` logs it and `0` keeps it redacted. When that second variable is unset, it falls back to the value of `OTEL_LOG_USER_PROMPTS`, so enabling prompts enables responses too.

For prompts without responses, set both variables:

```bash
export OTEL_LOG_USER_PROMPTS=1
export OTEL_LOG_ASSISTANT_RESPONSES=0
```